With an application due next week, a nursing student needs her identity photo on paper and not only as a file. She plans to have it printed on ordinary photo paper and wonders whether she must arrange the layout for printing herself.

The Passport & ID Photo plugin, listed in the Claude marketplace, offers a print sheet alongside the passport or ID photo that it makes from a picture in the user's MegaScenes library. The sheet comes in two sizes, one given in inches and one in centimetres: 4x6 in or 10x15 cm. It is optional, so someone who only needs the cropped and sized photo can go without it. The student, who does need paper, would take the photo together with the sheet in whichever of the two sizes suits her printing.